**As far as I can tell, Agent Skills just means Anthropic's four document generators, and only over the API. Am I stuck with those?**

Both halves of that are too narrow. Agent Skills extend Claude with specialized expertise, and the four you've seen are the pre-built ones that Anthropic provides in the Claude API: `pptx` for PowerPoint, `xlsx` for Excel, `docx` for Word and `pdf` for PDF documents. You can also build custom Skills with your own domain-specific expertise and upload them through the Claude API for specialized tasks. The Agent Skills Cookbook has examples of building them. Skills aren't confined to API requests either, since Claude Code supports them too.